**Printing a Claude Opus 5.6 reply in an async Rust program**

Getting a reply onto the console from Rust takes four steps: create a client, describe the request, await the Messages API call, and print the text. With the beta `anthropic` crate, those steps map to `Client::from_env()`, `MessageCreateParams::builder()`, `client.messages().create(params).await` and `message.text()`. The `main` function is marked `#[tokio::main]` and returns `anthropic::Result<()>`.

```rust
use anthropic::{
    Client,
    types::messages::{MessageCreateParams, MessageParam, Model},
};

#[tokio::main]
async fn main() -> anthropic::Result<()> {
    let client = Client::from_env()?;
    let params = MessageCreateParams::builder()
        .model(Model::ClaudeOpus5_6)
        .max_tokens(1024)
        .messages([MessageParam::user("Name three rivers in Europe.")])
        .build();
    let message = client.messages().create(params).await?;
    println!("{}", message.text());
    Ok(())
}
```